One chat message is enough to test tool isolation after you start self-hosted Claude Managed Agents with Docker Compose. With a session open, type "Run `hostname` with the bash tool and tell me the output." The agent executes the command and reports a hostname, which is the name of the container where the tool call happened. When that value starts with `cma-sandbox-`, the command ran in the session's sandbox container rather than directly on your machine.